**I assume the iOS app needs `ZOOM_VIDEO_SDK_SECRET` in its own config so it can sign tokens. Correct?**

No. The Video SDK iOS reference in the partner-built Zoom plugin, found in Anthropic's knowledge-work-plugins repository, lists `ZOOM_VIDEO_SDK_SECRET` as "Yes (server only)" in its Required column. You have the purpose right: the secret is used for JWT (JSON Web Token) signing of the Video SDK token. The location is the mistake, because that requirement applies to your server and not to the app. In the arrangement the reference describes, the token, `VIDEO_SDK_TOKEN`, is generated backend-side and sent to the iOS app for joining.